# The input of Claude Code's `Agent` tool

Among the tools built into Claude Code, `Agent` is the one that delegates. A call to it launches a new agent that handles a complex, multi-step task autonomously. Applications built on the Python Agent SDK see these calls in the message stream.

The tool used to be named `Task`. That name is still accepted as an alias when the tool is available to the session, and for backward compatibility the `tools` list in the init `SystemMessage` reports it as `Task`.

Two strings define the work. `description` is a short label of three to five words, and `prompt` is the task that the agent performs. The other fields are nullable:

| Field | Meaning |
| :- | :- |
| `subagent_type` | The type of specialized agent to use |
| `name` | A name for the spawned agent |
| `run_in_background` | A boolean for running the new agent in the background |
| `isolation` | `"worktree"` or `"remote"`, the isolation mode for the agent's changes |
| `model` | `"sonnet"`, `"opus"`, `"haiku"` or `"fable"`, overriding the model for this agent |
| `effort` | Reasoning effort: `"low"`, `"medium"`, `"high"`, `"xhigh"` or `"max"` |

An input of this shape might read:

```python
{
    "description": "Review test failures",
    "prompt": "Find out why the test suite fails and report the cause",
    "model": "opus",
    "effort": "high",
}
```

Two more keys remain in the schema but do nothing. `team_name` and `mode` are deprecated and ignored. A value such as `"acceptEdits"` in `mode` therefore leaves the subagent's permissions unchanged, because the subagent inheritance rules decide its permission mode.